**Search and call in a single response**

Finding a tool and calling it can both happen within one assistant response from the Claude API. Claude 4.5 or a later model may write some text, run the tool search tool, receive the results, write more text and then request the discovered tool, at which point the response ends with `stop_reason: "tool_use"`. The application's part follows standard tool use: run the tool and return a `tool_result`. The block that needs this reply is the `tool_use` block, with an ID such as `toolu_01XYZ789`.